Midway through building an agent for his tutoring company, Arjun finds a Substack tutorial whose request format differs from what he has seen in Anthropic's documentation. He asks Claude, running the launch-your-agent skill in Claude Code, which one to trust.

The skill's examples bank settles it. It acknowledges that community walk-throughs of Claude Managed Agents exist, including Substack and blog tutorials and a third-party onboarding repo, and calls them "fine as colour". It then tells Claude to "always defer to the official docs/cookbooks for API shapes."

So Arjun can read the tutorial for background, but the fields and structure of his API calls come from the official documentation and from the notebooks in the `managed_agents/` folder of anthropics/claude-cookbooks, which the bank treats as the canonical examples.